**Transport entry points in MCP TypeScript SDK v2**

`serveStdio(createServer)` is the stdio entry point in v2 of the Model Context Protocol (MCP) TypeScript SDK, where `createServer` is a factory function that returns a server. It replaces the v1 pair of `new StdioServerTransport()` and `server.connect(transport)`, although `StdioServerTransport` from `@modelcontextprotocol/server/stdio` also still works. On the HTTP side, Anthropic's mcp-builder guide for SDK v2 shows `createMcpHandler(createServer)`, `createMcpExpressApp()` and `toNodeHandler()` taking over from v1's per-request `StreamableHTTPServerTransport` combined with `express.json()`.